A boolean "run in progress" flag cannot tell one dynamic workflow run from another in a Claude Managed Agents (beta) session. There can be several runs, and the agent may start a further one during its turn after a run finishes. The client therefore keeps a set keyed by `workflow_run_id`, treating each run as open from its `workflow_run.created` event until the `workflow_run.status_ended` event with the same ID. In TypeScript:

```typescript
const openRuns = new Set<string>();
// in the switch on event.type:
case "workflow_run.created":
  openRuns.add(event.workflow_run_id);
  break;
case "workflow_run.status_ended":
  openRuns.delete(event.workflow_run_id);
  break;
```